A school administrator has just added a work-organizing plugin to Claude and wants a cheat sheet to tape beside her monitor, so she knows what she can type.

For Unpaid Intern, the Claude marketplace listing shows six slash commands, meaning commands typed with a leading `/`:

```
/briefing
/bro
/capture
/close
/connect
/debrief
```

Her notes on each could read as follows. `/briefing` covers the day and prep for tomorrow. `/bro` re-explains the last answer as if she got lost. `/capture` logs one commitment with owner, date, deliverable and source. `/close` writes the day log and names the first move next session. `/connect` links another work tool, resumes setup or fixes a failed connection. `/debrief` turns a transcript or notes into decisions, follow-ups, a meeting row and sources.